**Surely only the newest releases carry Anthropic's 30-day retention rule? We're still on Claude Fable 5.**

Claude Fable 5 carries it too. Anthropic calls the models under this rule Covered Models, and it designates seven of them:

* Claude Fable 5.2, Claude Fable 5.1 and Claude Fable 5
* Claude Mythos 5.2, Claude Mythos 5.1 and Claude Mythos 5
* Claude Opus 5.6

Every one requires 30-day data retention, and the requirement applies wherever the model is offered: the Claude API (Claude Platform on AWS included), Amazon Bedrock and Google Cloud's Agent Platform alike. The exception is an organization that qualifies to use the model with zero data retention. If your Claude API organization has standard data retention, it already meets the requirement.